At a fintech startup on a Claude Team plan, the platform engineer installed the Claude GitHub App long ago. He has admin access to the plugin repository and wants merged changes to reach staff without manual updates. Meanwhile, GitHub displays a notice he has been ignoring: "Claude is requesting updated permissions."

That notice matters. Automatic sync for a GitHub-synced plugin marketplace, the feature that lets Team and Enterprise owners distribute plugins from a repository, requires the Claude GitHub App's Webhooks (Read & Write) permission to be approved on the installation. GitHub shows the prompt on installations created before this permission was introduced. A repository admin or an organization admin has to approve it. The approval comes in addition to the rule that the person switching automatic sync on or off needs admin-level access to the repository on GitHub.